**How do I protect one tool's output from context editing on Sonnet 5.6?**

*My agent loads a project spec through a tool early on and depends on it for the whole run. I'm counting on the model to jot it down when clearing is about to happen.*

Don't assume it will see the clearing coming. Claude Sonnet 5.6 and Claude Opus 5.6 receive no warning before context editing (a Claude API beta, `context-management-2025-06-27`) clears tool results, and cleared content is removed, not summarized.

You have two options. One is to test that the model saves what it needs to memory in time. The other is to list the spec-loading tool in `exclude_tools`.